# Glossary for a Python async tool loop on the Claude Messages API

These terms apply to async tools, which let a slow tool call run in the background on models that support the feature. The names come from Anthropic's Python example.

**Running result.** A `tool_result` block with `"status": "running"`, sent as soon as the background work has started.

**Final result.** The `tool_result` that reports how the call ended. A successful one has no `status` field. One with `"status": "failed"` reports invalid input or an error that the work raised.

**Late result.** A final result sent after the running result of the same call.

**`tool_use_id`.** The ID that ties a result to its call. The running result and the later final result of one call both carry it. The example also uses it as the key of two dictionaries:

```python
running: dict[str, futures.Future[str]] = {}
packages: dict[str, str] = {}
```

`running` holds the futures, and `packages` holds the package names.

**Wait tool.** A tool with the type `wait_20261101` and the name `wait`, which takes a `max_wait_seconds` parameter. The example lists it last in `tools`:

```python
MAX_WAIT_SECONDS = 600

{"type": "wait_20261101", "name": "wait", "max_wait_seconds": MAX_WAIT_SECONDS}
```

**Wait call.** A call from Claude to the wait tool. The application's loop answers it.

**`ToolUnionParam`.** The element type of the `tools` list, which holds the custom tools and the wait tool together.

**`ToolResultBlockParam`.** The type of each result that the loop builds, running or final.

**`MessageParam` and `ContentBlock`.** The types that the example uses for the messages of the conversation history and for the blocks of a response. All four types are imported from `anthropic.types`.